Claude Tag's built-in fetch tool is how Claude opens web pages, and in an Anthropic-hosted environment the pages it opens follow the environment's network access setting. The environment is the sandboxed compute configuration that a Slack channel's sessions run in. When the work requires Claude to open and read pages instead of answering from search results, an admin gives the channel an environment that allows the hosts serving those pages.